**I'm setting up a self-hosted sandbox environment on the Claude API and I figured I'd need my own timer loop posting heartbeats for each work item. Is that the expected setup?**

No, you can skip writing that loop. The SDKs and the CLI include a pre-built environment worker that orchestrates sessions with self-hosted sandbox environments, and it calls the beta environment work endpoints automatically. Record Heartbeat (`POST /v1/environments/{environment_id}/work/{work_id}/heartbeat`), which keeps the lease on a work item, is one of those endpoints. They are documented as a reference only, and developers don't need to call them directly when running the pre-built worker.